A data analyst on a company laptop, where package installs are routed through an internal mirror, wants to try a chat app that analyzes spreadsheets. He needs to know what to have ready and whether the mirror will interfere.

The assistant-ui × Claude Managed Agents quickstart in anthropics/claude-quickstarts needs Node 22 or later and an Anthropic account with Managed Agents access. The commands to check, install and run are:

```bash
node --version
npm install
npm run dev
```

Authentication and provisioning of the agent come between installing and running. The app then opens at http://localhost:3000.

As for the mirror, the project's `.npmrc` pins the public npm registry, so a machine-wide mirror configuration doesn't get in the way of the `@assistant-ui` packages that supply the frontend.